**Q: Our company has two Claude organizations and one of them accepted the HIPAA agreement. Does that carry over to the other? And does it include everything Anthropic offers?**

Neither is the case. Anthropic's Business Associate Agreement (BAA) covers only the single organization that accepted it, so that acceptance does nothing for your second organization.

Within the organization that did accept, some features remain outside the agreement. The BAA excludes features such as Claude Console and Cowork in the cloud. It also excludes features currently in beta, such as Claude in Office, Claude Design, Claude Slides, and Claude Docs. Those names are examples of exclusions, so confirm the status of any other feature individually before treating it as covered.